**A minimum Claude Code version for the whole organization**

When a newer Claude Code version is required for an organization, a user on an older version has to update before going any further. The API refuses the request with a 400 whose code is `claude_code_version_too_old`. Two wordings describe this one situation. The earlier one said `Claude Code ... is older than the minimum version required by your organization's policy`. The current one reads like `Claude Code 2.1.285 or later is required for your organization`. Whichever text appears, the fix is the same update.